Documents, spreadsheets, presentations or PDFs can be generated server side by sending the URL of a `.js` builder script in a POST request to the ONLYOFFICE Docs Document Builder API (v8.2.0+). The ONLYOFFICE Developer Tools plugin in the Claude marketplace includes an agent skill with guidance on making these calls, and it is named `web-builder`.